The IT lead at an architecture firm wants a person to confirm every time Claude deletes a drawing from SharePoint or makes a link to one, whatever mode the staff member works in. Claude Desktop 20.12914.0 or later lets users approve such write tools of the local Microsoft 365 connector for more than one call, so the default isn't enough.

The control is `toolPolicy`, which sets each tool's approval state in the connector's `managedMcpServers` entry. A tool set to `"ask"` makes Claude ask before every call, in every mode. He should set it before devices update:

```json
{
  "toolPolicy": {
    "sharepoint_delete_item": "ask",
    "sharepoint_create_sharing_link": "ask"
  }
}
```

He should leave out any tool he blocks, because `"ask"` under a tool's exact name overrides a `"blocked"` for `"*"` or a wildcard.